**Decision guide: choosing a sandbox image for per-session Managed Agents sandboxes**

In self-hosted Claude Managed Agents (beta), a sandbox is where a session's commands run, so its image determines which tools the agent has. The right image depends on how sandboxes are launched.

**You use the `cma-sandboxes` Helm chart and shell tools are enough.** Keep the published image. It is Alpine Linux and includes the `ant` CLI, `bash`, `curl`, and `jq`. Don't plan on the agent installing anything more: the pod runs as a non-root user on a read-only root filesystem.

**You use the chart and need Python, Git, or similar.** Build your own pair of images from the repository at the release's tag. Both are needed, not only the sandbox image. Publish them to your registry as `cma-dispatcher` and `cma-sandbox`, using the chart's version as the tag, and point `image.registry` there. Pinned digests must be those of your builds.

**You launch sandboxes yourself, on any platform.** Use a spawn script. You start a poller on the host:

```bash
ant beta:worker poll --on-work ./spawn.sh
```

It claims work and invokes `spawn.sh` one time for each work item, and the script launches a sandbox for that single session. You choose the base image, provided it has `/bin/bash`. Install `ant` in it (the build needs `curl` just for that download) and end the Dockerfile this way:

```dockerfile
WORKDIR /workspace
VOLUME /workspace
ENTRYPOINT ["ant", "beta:worker", "run"]
```

At startup, the worker reads the session's details from environment variables. It exits after handling that one session.